A data scientist, Beatriz, has computed vectors for her text passages and keeps them in a notebook variable. She wants a proper place to store and query them, so that her Claude agent can retrieve knowledge from it.

A vector database does this job, and the Claude Cookbook tutorial "Claude RAG agents with LangChain v1", published on March 14, 2024, uses Pinecone. It installs the Python package `pinecone-client==3.1.0` and needs a Pinecone API key, which is free. The connection takes an import and one call:

```python
from pinecone import Pinecone

PINECONE_API_KEY = "<YOUR_PINECONE_API_KEY>"

# configure client
pc = Pinecone(api_key=PINECONE_API_KEY)
```

The package is installed as `pinecone-client` but imported as `pinecone`. The resulting `pc` object is the client that the tutorial goes on to use for listing indexes with `pc.list_indexes()`, creating one with `pc.create_index`, and connecting to it with `pc.Index`.